# What to log for each server-side fallback turn

An application that sends `fallbacks` with the beta `server-side-fallback-2026-07-01` lets the Claude API retry a refused request on another model. Four log columns answer most later questions about such turns.

| Column | Where it comes from | Why it matters |
|---|---|---|
| Model after a fallback | `to.model` in the last `fallback` block | A stream that falls back partway has already sent `message_start` with the requested model's name, so that event misattributes the answer. |
| Fallback model ran | Presence of a `fallback_message` entry | Sticky routing can send a turn directly to the fallback model. Nothing declines, so no `fallback` block exists, and this entry is how the turn is recognized. |
| Refusal details | `stop_details` and `usage.iterations` | These two fields explain a refusal that is still there after fallback. |
| Entry settings sent | The request's `fallbacks` entries | An effort or thinking value that the fallback model doesn't support becomes that model's default, and no error reports it. |

**Reading refused rows.** A refusal with a `fallback_message` entry is the most likely case: the fallback model declined as well, and the request needs rephrasing. A refusal where `recommended_model` holds a name means that this model was rate limited or overloaded. Call it directly or raise its rate limits.

**Reading settings complaints.** When a user says that a fallback answer ignored effort or thinking, check whether the entry set the field, and set it there if not. An override that makes the request invalid for that model shows up differently: a 400 beginning `the effective fallback request for '{entry}' is invalid`, whose `{reason}` tells you how to change the field.